CONTRIBUTING.md is the file in anthropics/claude-cookbooks to which the Claude Cookbooks issue guidelines send people who are ready to contribute code. According to the guidelines, it holds development setup instructions, code quality standards, PR (pull request) guidelines and testing requirements. The pointer appears under the Contributing Code heading of `.github/ISSUE_GUIDELINES.md`.